Section 10.3, Abbreviations, in the clinical trial protocol template of Anthropic's anthropics/healthcare repository spells out operational and statistical terms. Among them are CRF (Case Report Form), eCRF (Electronic Case Report Forms), CMP (Clinical Monitoring Plan), DCC (Data Coordinating Center), MOP (Manual of Procedures), SAP (Statistical Analysis Plan), SOA (Schedule of Activities), SOC (System Organ Class), ITT (Intention-To-Treat), ANCOVA (Analysis of Covariance), LSMEANS (Least-squares Means) and MedDRA (Medical Dictionary for Regulatory Activities).